The context window on Claude Opus 5.6 is 1M tokens, and no beta header is needed to get all of it. This matters for Messages API code being migrated from Claude Opus 4.7 or Claude Opus 4.6. If such code sends a beta header to obtain the 1M token window, that header should be removed as part of the move.